A museum's audio-guide scripts are drafted by a Python program that has collected odd customizations over the years. Its maintainer is writing an upgrade checklist and has marked mid-number library releases as "no testing needed, since we only use documented calls."

For the Anthropic Python SDK (the `anthropic` package), that line should change. The package generally follows SemVer, the major.minor.patch numbering convention, yet a backward-incompatible change may arrive in a minor version when it isn't expected to impact the vast majority of users in practice. This exception is separate from the two others, which cover changes to static types only and changes to undocumented internals. It is judged by expected impact on most users, so a program with unusual habits could be among the few affected.

The checklist should call for running the program's tests, particularly over the customized parts, before adopting a minor `anthropic` release.